**Decision guide: workflow or batch script in clinical-note-extract**

The clinical-note-extract skill in Anthropic's anthropics/healthcare repository has two ways to run extraction, and the size of the corpus decides between them.

**Up to a few dozen notes: the workflow.** Claude converts whatever the user supplied (pasted text, file paths, a directory, PDFs, a FHIR connector or a database query) into plain text and passes one `{id, text}` per note:

```
Workflow({
  scriptPath: "<this skill dir>/workflows/extract-batch.js",
  args: {
    notes:  [{id, text}, ...],
    schema: <the schema from step 1>,
    rules:  <Read references/rules.md verbatim>
  }
})
```

Here `schema` is the schema defined in the skill's first step, and `rules` is the content of `references/rules.md`, word for word. The workflow starts one `note-extract-worker` agent per note and returns one schema-enforced record for each. Those agents get no tools, because note text is untrusted. The ceiling of a few dozen notes per call exists because the text rides inline in `args`.

**Larger corpora: the script.**

```
bun <this skill dir>/scripts/batch.ts <notes-dir> <schema.json> records.jsonl
```

Trusted code reads the files, and the script spawns one tool-disabled extraction per note under the same rules. Work then resumes at validation, using `records.jsonl`.

**What follows either choice.** Extraction yields only what was read in the note, and all checks come afterwards. Validation runs in the calling session, is deterministic and involves no model judgment. Its span check takes every non-null field, confirms that the cited `span` occurs verbatim in that note's source text and attaches `span_verified`.